Approving read-only tools automatically in the Claude Agent SDK takes two checks: that the event is `PreToolUse`, and that the tool is Read, Glob or Grep. Failing either yields `{}`. Passing both yields `permissionDecision: "allow"` with the reason `Read-only tool auto-approved`, which skips most, not all, permission prompts. Python reads `input_data["hook_event_name"]` and `input_data["tool_name"]` in a callback such as `auto_approve_read_only`. The TypeScript version is `autoApproveReadOnly`:

```typescript
const autoApproveReadOnly: HookCallback = async (input, toolUseID, { signal }) => {
  if (input.hook_event_name !== "PreToolUse") return {};

  const preInput = input as PreToolUseHookInput;
  const readOnlyTools = ["Read", "Glob", "Grep"];
  if (readOnlyTools.includes(preInput.tool_name)) {
    return {
      hookSpecificOutput: {
        hookEventName: preInput.hook_event_name,
        permissionDecision: "allow",
        permissionDecisionReason: "Read-only tool auto-approved"
      }
    };
  }
  return {};
};
```